Publishing a site update or a growth workflow when ready, after reviewing the results, is the final step of the working pattern described for one Claude plugin. The earlier steps take place directly in the Claude conversation: starting a task, checking how it is progressing, and offering feedback. This is how a user works with Ploy, the AI marketing platform listed in the Claude marketplace.